Every Claude Managed Agents agent needs a readable label and a Claude model; its other configuration fields are optional. The label, 1 to 256 characters long, goes in `name`. For the model, a plain ID such as `"claude-opus-5-6"` is enough, while the object form accepts `speed`, `effort` and `inference_geo` alongside `id`. Either form goes in `model`, and both fields are passed to `agents.create()`.